**Q: I assumed Claude Code's Plan Mode just thinks about my prompt and doesn't actually touch the terminal. But I saw it running commands. Is something wrong?**

Nothing is wrong. Plan Mode does real investigation: it takes your prompt, then reads files and runs shell commands to analyze your codebase and research the implementation you suggested. The thing it holds back from is editing your source files.

So seeing Claude Code read files and run shell commands while the status bar shows "plan mode on" is normal. That research goes into the detailed plan Claude returns, which you can review and accept before it works through the implementation.